**Why doesn't MCP just add more Core Maintainers if they're stretched thin?**

*Seems like the obvious fix as the project grows, right?*

The small number is deliberate. Core Maintainers hold final decision-making authority over the technical direction of the Model Context Protocol (MCP), which SEP-2148 (the Contributor Ladder, created 2026-01-15) calls the highest level of trust in the community. Limiting the role keeps the technical vision coherent while the project scales. When bandwidth becomes a concern, the remedy is clearer delegation to Maintainers, Working Group Leads and Interest Group Facilitators, and the number of Core Maintainers is not expanded to solve it.